Get Slack Workspace returns `404` for one kind of ID that the Claude Tag API (beta, Claude Enterprise only) reports itself. A channel stored under a Slack Enterprise Grid's ID inherits any settings that an owner stored on the Grid. The source of such a setting is labeled `slack_workspace`, yet passing that source's ID to Get Slack Workspace, which is `client.beta.organization.claude_tag.slack_workspaces.retrieve` in the Python SDK, gives `404`. Look in claude.ai for those settings.